Among the troubleshooting cases for server-side fallback, the Claude API beta that retries safety classifier refusals on other models, is a response from an unexpected model. Several routing rules bear on which model ends up answering. With `"fallbacks": "default"`, the refusal's category picks the model, and Anthropic sets that routing for each model and can change it. A model that the caller can't access is dropped with no error. Passing a list to `fallbacks` instead names the models and their order, provided each is a permitted fallback model for the requested one.